**Making repeated computer-use history cheaper to re-send**

To re-send a long agent history more cheaply and with noticeably less latency, a request can mark how far the API may serve it from cache on the following call. The marker is:

```
cache_control: {"type": "ephemeral"}
```

Anthropic's computer-use-best-practices quickstart (in the claude-quickstarts GitHub repository) attaches it in two places: the system prompt, and the last tool-result block in the latest user turn. A developer can watch how often the cache hits by comparing `cache_read` with `in` on the `[usage]` line printed every turn. The file that places both breakpoints is `loop.py`.